**Recipe: denying a Claude Managed Agents tool call with a reason (TypeScript)**

**Goal.** An agent has a deployment tool set to `permission_policy: { type: 'always_ask' }`. A reviewer approves or rejects each call, and a rejection should tell the model what went wrong.

**What happens first.** Under `always_ask`, the call's event arrives with `evaluated_permission === 'ask'` and the session idles until a `user.tool_confirmation` event answers it. With async tools only the call waits and the idle might not come, so the code reacts to the tool-use event.

```ts
for await (const event of stream) {
  if (
    (event.type === 'agent.tool_use' || event.type === 'agent.mcp_tool_use' || event.type === 'agent.custom_tool_use') &&
    event.evaluated_permission === 'ask'
  ) {
    const allowed = await approve(event)
    await client.beta.sessions.events.send(session.id, {
      events: [
        allowed
          ? { type: 'user.tool_confirmation', tool_use_id: event.id, result: 'allow' }
          : {
              type: 'user.tool_confirmation',
              tool_use_id: event.id,
              result: 'deny',
              deny_message: 'Deploy to staging first.',
            },
      ],
    })
  }
}
```

**Notes on the ingredients.**

`approve()` is a function that you write. It can put the question to a person or apply a rule of yours, and it should refuse when nobody is attending.

`tool_use_id` takes the ID of the event itself, which typically looks like `sevt_...`. A `toolu_...` ID is the wrong value. `result` is one of two strings, `'allow'` and `'deny'`.

`deny_message` appears in the deny branch alone, because that is the only result it goes with. The field is optional, and whatever you write there is surfaced to the agent as the reason for the rejection.

Several calls may be pending together. The loop handles that case, since it sends one confirmation for each `ask` event, addressed to that event's ID.